# Briefing: content block and container types in the Claude API beta Messages reference

The beta Messages reference of the Claude API defines several union types, meaning types whose value can be any one of a listed set of alternatives. Three of them concern content blocks, and their similar names hide different memberships.

**`BetaContentBlock`** includes `BetaTextBlock`, `BetaThinkingBlock` and `BetaRedactedThinkingBlock`, followed by 15 more types. That makes 18 alternatives.

**`BetaContentBlockParam`** is larger. It names `BetaTextBlockParam`, `BetaImageBlockParam` and `BetaRequestDocumentBlock` first and then has 21 more types, for 24 in total.

**`BetaContentBlockSourceContent`** is the narrowest of the three. A value of this type is either a `BetaTextBlockParam` or a `BetaImageBlockParam`, and nothing else. Both of those alternatives also belong to `BetaContentBlockParam`, while `BetaRequestDocumentBlock` is a member of `BetaContentBlockParam` without being a permitted `BetaContentBlockSourceContent`.

Two further types describe containers, and both are objects, not unions. `BetaContainer` holds information about the container used in a request, and it relates to the code execution tool. `BetaContainerSkill` is a response model that describes a skill that was loaded in a container.

| Type | Kind | Contents |
|---|---|---|
| `BetaContentBlock` | Union | 3 named first, 15 more |
| `BetaContentBlockParam` | Union | 3 named first, 21 more |
| `BetaContentBlockSourceContent` | Union | Text or image param |
| `BetaContainer` | Object | The request's code execution container |
| `BetaContainerSkill` | Object | A skill loaded in a container |